**What each health indicator for Inference hooks can and cannot prove**

With Inference hooks, a Claude Enterprise feature, Anthropic holds prompts and tool calls until the organization's AI security server returns an allow or deny verdict. The endpoint health area of the settings page in claude.ai reports on that server, and each indicator has a limit worth knowing.

**Endpoint status** takes one of four values: Healthy, Tripped, Not enforcing, or Not configured, the last appearing until an endpoint is saved. Tripped refers to the circuit breaker, which stops enforcement after sustained failures attributable to your server.

**Block rate** is the share of your server's verdicts that were denials. It is displayed while the rollout percentage is below 100.

**Failures per minute** is an average of webhook failures across the last 2 minutes. It counts everything, including network and DNS errors that never trip the breaker, so it does not predict a trip. The number can be high while **Circuit breaker tripped**, the field that gives the time of the last trip if there was one, stays empty.

**Recent errors** is a short memory. It keeps the 10 newest failures, each with a time, an error type and a category, and clears an hour after the last one. Request content and the endpoint URL never appear. The category `webhook_error` means trouble with your endpoint or the connection to it. The category `relay_error`, paired with `DlpWebhookRelayError`, means the failure was inside Anthropic's systems, your server usually wasn't contacted, and the breaker doesn't count it.

One limit applies to the whole panel: it is best-effort. If Anthropic cannot read the counters, the panel shows zero failures and no errors and gives no error of its own. Zeros are therefore consistent with both a healthy server and a failing one.